Picture a chat app on the Claude API that offers users a switch for looking things up online. Each time the switch flips between requests, the cached system prompt and the cached conversation messages are invalidated, the two levels that come after `tools` in the prompt caching hierarchy. This is the effect of turning web search on or off, and turning citations on or off invalidates those same two caches.